Any removal command containing `mcp-tunnel-3` acts on the new install, and so does one run from that install's directory. This matters during cleanup after replacing a Claude Enterprise MCP tunnel marked "This is a beta tunnel", since `mcp-tunnel-3` is reserved for the replacement. Stop each install of the old tunnel under its own name, which defaults to `mcp-tunnel`. When deleting the old credentials, use commands in which `mcp-tunnel-3` doesn't appear.